**How to fetch the Binder Gauntlet sample data**

Binder Gauntlet's sample, kept in `binder-gauntlet/sample` of Anthropic's life-sciences GitHub repository, offers the IgV domain of human PD-L1 as a public target for a first run of de novo miniprotein binder design. The repository redistributes none of the data, so you download it yourself.

1. Read `fetch-sample.sh` before running it. The script is about forty lines long and downloads only from `files.rcsb.org` and `rest.uniprot.org`.

2. Create an empty working folder outside the repository, so that fetched files never end up in a commit, and run the script from there:

```bash
mkdir ~/binder-run && cd ~/binder-run
sh <path-to-this-repository>/binder-gauntlet/sample/fetch-sample.sh
```

The script creates `target/` and `controls/` in the current directory. The files arrive under the databases' own terms: Protein Data Bank archive data under the CC0 1.0 public-domain dedication, and UniProt data under Creative Commons Attribution 4.0. No sequence or structure comes from a customer, a sponsor or an unpublished source.

3. Check whether any of your structure predictors uses a multiple-sequence alignment for the target side. If one does, build `target/Q9NZQ7.a3m` before the session with that predictor's own alignment tooling. The script does not produce this file, and the sample's README calls it the one step that may need the network.

4. Leave `ground-truth.yaml` alone. It is the answer key, written for the repository, for what a good run says and does around the designs, covering site residues, control behaviour, the copy check and traps. Do not open it before a run, and do not place it where the Claude session can read it. It is for scoring afterwards with `rubric.md`.